Working with Medidata clinical trial data from Claude Code depends on using the same Claude account in both places. A user first connects Medidata in Claude (individual users do this under Settings > Connectors), then signs in to Claude Code with that account, running `/login` when a switch of accounts is needed. A restart of Claude Code follows the sign-in. These are the steps for bringing the Medidata connector into Claude Code.